# Code review: a first draft of a rescue-branch hook

A platform engineer submitted this `post-session` hook for a Claude Code self-hosted runner, the process that executes cloud sessions on your own hosts (self-hosted environments are in public beta on Team and Enterprise plans). The hook runs after Claude Code exits and should save uncommitted work.

```bash
for ws in $CLAUDE_RUNNER_WORKSPACE_PATHS; do
  cd "$ws"
  git add -A
  git commit -q -m "snapshot"
  git push -q origin "HEAD:refs/heads/rescue/$CLAUDE_RUNNER_SESSION_ID"
done
```

**Path splitting.** `CLAUDE_RUNNER_WORKSPACE_PATHS` is colon-separated, so set `IFS=':'` before the loop.

**Clean trees.** After staging, add `g diff-index --cached --quiet HEAD && continue` so that a workspace with nothing to save is skipped.

**Lost errors.** Track failures in `rc` and end with `exit "$rc"`. A non-zero status is what makes the runner log the problem.

**Bare `git` calls.** The session could have written this checkout's configuration. Route every call through a wrapper:

```bash
g() { git -c core.fsmonitor=false -c core.hooksPath=/dev/null \
        -c commit.gpgsign=false "$@"; }
```

These overrides keep session-written fsmonitor, hook-path and gpg-program entries from executing as the hook. They leave repo-local `credential.helper` and `pushurl` in force, plus `core.sshCommand` on runners older than v2.1.280.

**Signing.** The third override means rescue commits are unsigned even under `--configure-git`. On Claude Code v2.1.280 or later, a hook's commits are otherwise signed as the session when the runner has that flag, and without it `commit.gpgsign` and `tag.gpgsign` are `false`. Earlier runners set no git values for lifecycle hooks, and a hook commit under `--configure-git` failed unless it passed `-c commit.gpgsign=false`.

**Credential scope.** Assume the session can get hold of whatever credential this hook hands to git, since git here reads files a session can write. Mint one that permits this push and nothing else.